Accessibility, forms, performance and UI components are the subjects of 129 real-world developer use cases, and these sit alongside 102 modern web features drawn from CSS & Layout, HTML & DOM, and JavaScript & APIs. Together the two counts describe the coverage of Modern Web Guidance, a Claude marketplace plugin that supplies web platform expertise to a coding agent.